**A work item refused because a memory path is occupied**

A self-hosted Claude Managed Agents worker turns down a work item when the path needed for one of the session's memory stores is already taken. Making that folder in advance therefore blocks the session. The SDK worker (`EnvironmentWorker`, in Python, TypeScript or Go) expects to add the folder itself at session start and to delete it at session end. Host setup should stop at the parent, `/mnt/memory`, and leave the per-store directories beneath it to the worker.